Message text, attached files and inline artifacts (structured documents that Claude writes within a chat) are absent from the Compliance API's chat listing for Claude Enterprise, which carries only metadata like `id`, `model`, `user` and `tags`. Taking an `id` from that listing and placing it in the path below fetches the content with cURL:

```bash
curl --fail-with-body -sS \
  "https://api.anthropic.com/v1/compliance/apps/chats/claude_chat_01H5CWunD7RpVJ5bHa8RCkja/messages" \
  -H "x-api-key: $ANTHROPIC_COMPLIANCE_ACCESS_KEY" \
  -H "anthropic-version: 2026-10-21"
```

This endpoint is named Get chat messages, and an export repeats the call for every chat.